**Q: My understanding is that `allowMobileSimulatorToolsOutsideSandbox: true` overrides whatever else disables the simulator tools. Correct?**

Not correct. That managed setting addresses the required sandbox: it turns Claude's iOS Simulator tools back on in Claude Code Desktop while the sandbox stays required, and the build scripts and apps those tools run execute on the Mac outside the sandbox. Two other settings keep the tools off even when it's `true`:

* `disableMobileSimulatorTools` set to `true`
* Claude Desktop's `allowedWorkspaceFolders` policy set on the Mac, which turns the tools off on Claude Desktop v5.1231.0 or later

The tools stay off while either one is set, so the administrator must remove whichever is present. The simulator pane is a public beta on macOS.